A developer of a Go trip-planning app uploads draft itineraries to Claude with a one-hour lifetime. He is writing help text for the upload screen and has typed, "Your draft is erased after an hour." He wants to know whether the timer backs up that sentence.

It does not give that guarantee. In the Claude Files API, expiry is set with `ExpiresInSeconds` on `anthropic.FileUploadParams` in the Anthropic Go SDK (`client.Files`, no beta header, SDK 1.65.0 or later). Expiry is not a guaranteed-deletion control, so it should not be assumed to mean that a file's data has been deleted.

What he can count on is narrower: the value sets when the file expires, and a message that references an expired file fails. With `ExpiresInSeconds: anthropic.Int(3600)`, accurate help text would say that the draft expires an hour after upload, without promising erasure.